Seeing three lines for one day in an Enterprise usage report (one for Chat, one for Cowork, and a third combined one) is expected during a staged rollout of the new unified Claude experience. The deciding factor is whether each individual member had access when they did the work. Members in roles that already have the experience are reported on the combined line, and the rest still appear under Chat or Cowork. That third line is labeled Chat and Cowork unified.